# Decision guide: how to grant GitHub repositories to Claude Tag

Once GitHub is linked to your Claude organization, repository grants happen in Claude Tag admin settings. GitHub's own settings are not where this is done.

## Who is granting?

- **An Owner, or someone with the Claude Tag Admin permission** in the Claude organization, can grant repositories.
- **A channel manager** can add repositories to their own channel only, and only repositories on which their GitHub account is an admin.

## Which page to use?

Three places offer the repositories that the Claude GitHub App's installations reach: the GitHub page, a bundle's page, and a workspace's or channel's own page. A repository doesn't have to be in a bundle before you grant it.

| Goal | Approach |
|---|---|
| Different repositories for each workspace or channel | Pick them per place on the GitHub page |
| The same set for a group of places | Put the repositories in a bundle, a set of access shared by the places it applies to |
| One more repository for a place you're already looking at | Add it from that place's own page |

For the last row, open the workspace or channel from the **Channels** tab. Under **Claude's access**, click **Add**, select **Repository**, choose the repository on the **Repositories** tab, and click **Add**.

## Named repositories or all of them?

Picking repositories one by one grants those repositories. Choosing **Every repository in** an account goes further: repositories created in that account later are included as well. Claude Tag asks you to confirm this choice with **Connect all**.